Two dates compete on a task card at a supply-chain forecasting company: one computed from when Anthropic flagged some messages, and one copied from a later follow-up. A reviewer heading on leave asks whether the follow-up buys extra time.

It doesn't. In Enterprise Frontier Safeguards (beta), a team has 7 calendar days to respond to a Safety Case, Anthropic's request to investigate messages, counted from `created_at` in the Safety Case file. The follow-up is a Safety Notice. Its `respond_by` field says when Anthropic asks for an answer, and it never extends those 7 days. It can also be `null`, so the card must cope with no date.

For a Safety Case with `"created_at": "2026-11-23T18:42:07Z"`, the window ends at `2026-11-30T18:42:07Z`, whatever `respond_by` holds in any notice.